# Worked example: a report with gaps after a hand-run tagging session

Tomás, a finance analyst, sees that a report shows no `cost-center` value for one project. His colleague Wen had tagged it that morning through the Claude Admin API for project tags (beta header `ce-project-tags-2026-10-09`). They go through her terminal history.

**Call 1: `400`, no error code.** Wen had pasted the ID from a classic project's URL. That ID lacks a prefix that the endpoint expects, which returns this error. A malformed body or query parameter does too, as does exceeding the limit on tag keys in a request or tags on a project.

**Call 2: `400` with an error code.** With a correct ID, she sent four tags together. Such errors don't name the tag at fault, so she switched to one tag per request.

**Calls 3 and 4: accepted.** `team` and `region` were set. Accepted requests take effect, so the project was now partly tagged.

**Call 5: `503`.** This was the `POST` for `cost-center`, and Wen stopped there. The change might already be in place, or it might not. A repeat leaves the same result, so she resends it now and it succeeds. The fourth tag, the one still untested, remains to be sent.

**Back to the report.** The tag changed minutes ago, so Tomás will look again later. If the value is still missing or outdated then, he has three causes to check: the usage came before the tag, the usage has no project, or the project was upgraded.